A contractor named Yusuf was handed a secret and a Linux host, but he has no access to his client's claude.ai admin settings. He has started the process that is meant to run Claude's sessions and wants proof that it connected, ideally without messaging the administrator.

For a Claude Code self-hosted environment (public beta on Team and Enterprise plans), the runner's own log gives that proof. The runner is the `claude self-hosted-runner` process that executes sessions on the host. Once it has registered with its environment, it logs this line:

```
Registered: runner_id=<runner-id>
```

It then begins polling for work. The line carries the same signal as the status shown on the **Cloud environments** admin page, so Yusuf can confirm registration from his terminal. The runner and terminal steps of the setup need no claude.ai role.